An app studio shows its Claude credentials on an internal page, sorted into folders by the workspace each one belongs to. Following a version upgrade, every credential has dropped into the folder marked "unknown".

The page lists API keys through the Claude Admin API and files them by `workspace_id`. API keys stopped returning that field in Claude API version `2026-10-21`. The workspace ID moved to `scope.workspace_id`, which holds the ID of the key's workspace, the default workspace included. A key scoped to the organization has no `scope.workspace_id`, so it needs a folder of its own.

In Python, for keys fetched with `anthropic-version: 2026-10-21`:

```python
workspace = key.get("scope", {}).get("workspace_id")
folder = workspace if workspace else "organization-wide"
```

Keys in the default workspace end up under that workspace's ID, and only organization-scoped keys take the second branch.